# Decision Guide: Proceed or Stop After Gathering Earnings Materials

In Anthropic's financial-services repository, the earnings-reviewer plugin's earnings-analysis skill makes Claude verify its research before moving from Step 2 (gathering materials) to Step 3 (extracting metrics). These questions follow its rules.

**Was the quarter found by searching?** The checklist wants an actual search for "latest earnings," not an assumption from the current date, plus confirmation by dates that this is the most recent quarter. Stop if no search or access took place, if the work rests on memory or training data, or if the first result was taken without verifying its date.

**Has the press release been read?** It is usually on the investor relations site under "Press Releases" or "News," as PDF or HTML. Reading it confirms the quarter and supplies the reported numbers, and its date should match the Step 1 release date, within the last 1-3 months. Stop if the release is more than 90 days old or its exact date cannot be stated.

**Has the call transcript been opened and its date verified?** Look on the company's investor relations site, where some companies post transcripts, or on Seeking Alpha; AlphaStreet and Motley Fool are alternatives. If none is out yet, listen to the webcast replay or note that the transcript must be awaited. Stop if its date does not match the release date or the materials show different quarters.

**Are the numbers complete?** Proceeding requires full results from the release, including revenue, earnings per share and margins, together with pre-earnings consensus estimates and their source date.